An agent that searches the web and synthesizes findings takes only a few lines of Python. The developer supplies a research prompt, a model such as `claude-opus-5-5` and one tool, while the timing of searches, the queries and the synthesis are left to the agent:

```python
from claude_agent_sdk import ClaudeAgentOptions, query

messages = []
options = ClaudeAgentOptions(
    model="claude-opus-5-5",
    allowed_tools=["WebSearch"],
    setting_sources=[],
)
async for msg in query(prompt="Research the latest trends in AI agents.", options=options):
    messages.append(msg)
```

The tool is the built-in `WebSearch`, and the entry point is `query()` from the Claude Agent SDK.